How long does a session transcript last in Claude Managed Agents (beta)? It stays until you remove it, as sessions are stateful resources and deletion is up to you. On retention terms, Managed Agents is listed as not eligible for zero data retention (ZDR). A single case falls outside that status, namely self-hosted Managed Agents under Legacy ZDR.